**I'm not confident about testing. Once the create-plugin workflow has built my plugin, am I left to figure that out alone?**

You get a choice. In Phase 7 (Testing & Verification) of `/plugin-dev:create-plugin`, the Claude Code plugin-building workflow in Anthropic's plugin-dev plugin, Claude is told to ask you this: "I've prepared the plugin for testing. Would you like me to guide you through testing each component, or do you want to test it yourself?" If you ask for guidance, the workflow has Claude walk through testing each component with specific test cases. The question comes after Claude has given installation instructions, a verification checklist and testing recommendations, so someone testing alone has those to work from.